**If I connect a Discord bot to Claude Code, do I need a public URL so Discord can reach my laptop?**

There is no URL to expose. For chat platforms such as Discord and Telegram, the Claude Code channel plugin runs locally and polls the platform's API for new messages. A channel here means an MCP server that pushes events into your Claude Code session. When someone sends your bot a direct message, the plugin receives it and forwards it to Claude.

Because your machine asks the platform for messages, the platform never has to call into it. Webhook channels work differently, since they listen on a local HTTP port. Channels are in research preview, and Team and Enterprise organizations have to enable them explicitly.